A university instructor teaching agent design prints raw replies from Claude in class, and students can't tell who triggered each function call.

The Claude Cookbook's Programmatic Tool Calling (PTC) tutorial includes a Python visualization helper that draws each Claude API response as a tree showing the model, stop reason, token counts and content blocks. Each tool call gets an ID, an input and a caller line. In the tutorial's baseline run (November 24, 2025, `claude-sonnet-4-6`), which used traditional tool calling, the calls were labeled `Caller: model (direct)`, meaning the model itself issued them. PTC works differently: Claude writes code that calls tools inside the Code Execution environment.

The helper belongs to the cookbook's own utilities. The tutorial requires Python 3.11 or higher and Anthropic Python SDK >= 0.72. She loads the helper once and captures each `response` from `client.beta.messages.create`:

```python
from utils.visualize import visualize

viz = visualize(auto_show=True)
viz.capture(response)
```